**Cleaning up a Managed Agents session that is still executing**

Archiving and deletion are both unavailable while the agent in a Claude Managed Agents session is actively executing, a status reported as `running`. The session has to reach `idle` first. In the Python SDK, `client.beta.sessions.retrieve(session.id)` returns the session, and its `.status` shows when that has happened. To get there in the Managed Agents beta, send one event with nothing else alongside it: `user.interrupt`.